A user who logs in with `ant auth login --profile admin --scope org:admin` and runs `export ANTHROPIC_PROFILE=admin` has one more thing to check before applying a Terraform configuration. Both `ANTHROPIC_API_KEY` and `ANTHROPIC_AUTH_TOKEN` should be unset whenever a profile is the intended credential. The reason is order of precedence: those two variables are what the Anthropic Terraform provider uses first.